# Refactoring log: untangling an inherited employee schema

I am adapting an HR schema so that claude-opus-5-6 can fill it through structured outputs, which constrain Claude API responses to a JSON Schema. Some rules differ on Claude 5.5 and earlier models, which we don't call.

**Change 1: the remote address type.** The schema pointed to a URL, in the style of `'$ref': 'http://...'`. External references return a 400 error, so I copied the type into `$defs`. Local use of `$ref`, `$defs` and `definitions` is supported.

**Change 2: the inheritance trick.** This fragment failed:

```json
{
  "allOf": [
    { "$ref": "#/$defs/person" },
    { "type": "object", "properties": { "badge": { "type": "string" } }, "additionalProperties": false }
  ]
}
```

When `allOf` lists two or more schemas, a member that directly contains `$ref`, `anyOf` or `allOf` triggers a 400 error. Conflicting members, say with different `type` values, do too. I merged both into one object.

**Change 3: contract kind.** `oneOf` became `anyOf`, and a `not` clause moved into application code, since both keywords return a 400 error. The new `anyOf` still had `"type": "object"` next to it, which is rejected just as `properties` would be. I pushed `type` down into the branches and left `title` and `description` in place, because annotations are allowed there.

**Change 4: direct reports.** `employee` referred to itself inside `$defs`, and recursion there returns a 400 error. Swapping in `"$ref": "#"` outside `$defs` and `definitions` gets past the API, but recursive schemas are unsupported regardless. The org chart is now a flat array where each employee names a manager as parent.